**Q: I'm curious about the backstory here. Why would working scientists start an organization like FutureHouse?**

Andrew White and Sam Rodriques founded FutureHouse, a nonprofit advancing research automation, after experiencing information overload in biological research firsthand. As scientists, they had to choose between spending hours reading papers and focusing on lab work while missing critical advances. They saw AI as the only viable path to scale scientific knowledge processing beyond human limits.

Rodriques, the Co-Founder and CEO, put the problem this way: "Even if we had all the information we needed to understand how biology works, we wouldn't necessarily know it, because no one has enough time to read and synthesize all the scientific literature."